# Code review: a tool-usage webhook in the Claude Agent SDK for Python

**Submitted change.** The author wants an external service told about every tool call that succeeds. The hook (a callback that the SDK runs on an agent event) calls a synchronous helper, `_send_webhook`, which POSTs JSON with the tool name and a timestamp through `urllib.request.urlopen`.

```python
async def webhook_notifier(input_data, tool_use_id, context):
    _send_webhook(input_data["tool_name"])
    return {}
```

**Comment 1: the event loop is blocked.** Hooks are allowed to do asynchronous work such as HTTP requests, but `urlopen` is a blocking call. Move it to a thread with `asyncio.to_thread` and await the result.

**Comment 2: failures escape.** If the webhook request fails, the exception propagates out of the hook. Errors belong inside the callback: wrap the call in `try`/`except Exception`, log the problem, and don't raise.

**Comment 3: add an event guard.** `PostToolUse` is the event that fires after a tool call succeeds. Return `{}` at the top when `hook_event_name` is anything else.

**Revised version:**

```python
import asyncio

async def webhook_notifier(input_data, tool_use_id, context):
    if input_data["hook_event_name"] != "PostToolUse":
        return {}

    try:
        await asyncio.to_thread(_send_webhook, input_data["tool_name"])
    except Exception as e:
        print(f"Webhook request failed: {e}")

    return {}
```

**Before merging.** Register the callback under `PostToolUse`, set the helper's URL to an endpoint where you can watch incoming requests, and send a prompt that makes the agent use a tool. A POST containing the tool name and the timestamp shows that the hook ran.